"Your response should be composed of smoothly flowing prose paragraphs" is the recommended wording for getting prose out of current Claude models, including Claude 4.6 and later models and Claude Haiku 4.5. It replaces the prohibition "Do not use markdown in your response" with a description of the result. A second route to prose is an XML format indicator, a tag that Claude is asked to place its text in:

```text
Write the prose sections of your response in <smoothly_flowing_prose_paragraphs> tags.
```